Keeping hours, holiday hours, services and photos up to date is part of running a local business online, as are replying to Google reviews and putting out local posts. These tasks can be done from Claude, with the changes made once the user has given approval. The Claude marketplace plugin that lists these abilities is Windsor.ai for Local Business, which works through Windsor.ai.